One shared formatting helper in a ski resort's admin tool turns every empty budget value into the word "Unlimited". The developer reuses it on a detail view that loads a single configured cap by ID, and wonders whether the label is still true there.

It may not be. In the Spend Limits API for Claude Enterprise organizations, a `null` `amount` depends on the row. On a member's effective row, from `GET /v1/organizations/spend_limits/effective`, `null` means unlimited, and `"0"` means that the member cannot use Claude beyond their plan's included usage. On a configured row, from `GET /v1/organizations/spend_limits/{id}`, `null` says only that no numeric spend limit is set. That row cannot distinguish unlimited from included-usage-only. The detail view should display "No numeric limit set" and read the member's effective row before claiming anything more. Both calls require the `read:spend_limits` scope.